**I gave our admin `https://hooks.example.com/claude/verdict` for Inference hooks. Will calls land there, or on some subpath below it?**

They land on exactly that URL. Inference hooks (Claude Enterprise only) treat the whole configured URL as the endpoint. Anthropic adds no fixed suffix, so `/claude/verdict` is as valid as any other path that suits your AI security server, the service that returns allow or deny verdicts.

Make sure the address is the final destination. The server must respond without redirects, so if your proxy forwards `/claude/verdict` to another location with a redirect, such as a version with a trailing slash, have the administrator configure the target URL instead.